`enabledPlugins`, the Claude Code setting that turns plugins on or off, serves a different purpose in each developer-level file. In user settings it holds your personal plugin preferences. In local settings it holds per-machine overrides, gitignored when Claude Code saves a setting there. In project settings it turns plugins on for everyone in the repository, but it doesn't install them, so each user still installs the plugins.